**Q: Is anyone actually running Claude Managed Agents in production, or is it all demos?**

The launch-your-agent example bank (collected 2026-06-14) answers that question by pointing to customer stories in two Claude blog posts: "the evolution of agentic surfaces" (https://claude.com/blog/building-with-claude-managed-agents) and "Claude Managed Agents: get to production 10x faster" (https://claude.com/blog/claude-managed-agents). In the bank's reading, the stories share a common thread, which is also its pitch to founders. The agent operates inside systems the company already uses, such as its codebase, wiki, ticketing and chat, and the managed harness "removes the infra build entirely."